Home-renovation estimates take dozens of exchanges, so one developer's estimator bot halves its message list at an arbitrary index and condenses the first half. The bot returns thinking blocks on a model with preserved thinking, which makes the index matter. In keep-tail compaction (a Messages API beta on select models, header `compact-2026-09-04`), older messages are summarized and recent ones are resent verbatim, and one condition for valid kept thinking limits the cut's position. A cut between an `assistant` reply and the following `user` message meets that condition. When every turn is one `user` message plus one reply and the history ends in a reply, this Python split lands there:

```python
KEEP_TURNS = 2
split = -2 * KEEP_TURNS
older, recent = history[:split], history[split:]
```

`recent` starts with a `user` message. The other conditions for kept thinking still apply, and each tool call must stay on the same side as its result.